The Anthropic webinar "How Anthropic works with Claude Tag in Slack" includes a live demo of how Claude Tag, the @Claude in Slack, works in practice. The demo has three subjects. One is tagging Claude in a thread, another is ambient triage, and the third is long-running tasks that hand back when done. The webinar is available on demand.